**`@file` references and where they are written**

An `@file` reference makes the `ant` CLI load a file's contents into a string or binary field of a Claude API request. It is a path with a leading `@`, wrapped in quotes, and it can appear in a stdin document or inside a structured flag value, as in `data: "@./scan.pdf"`. A flag whose argument is itself a file path follows a different rule and accepts the path bare:

```bash
ant files upload --file ./report.pdf
```